**A writing prompt that expects notes**

Arjun writes lab automation scripts for a materials research group. His pipeline already returns a reviewer's notes to Claude, but his writing prompt never mentions notes, and it doesn't separate the plan from the code he needs to save.

The example generator prompt in the Claude Cookbook's evaluator-optimizer recipe (December 2024) covers both gaps. In that pattern the generator is the LLM call that produces a solution, and a second call evaluates it in a loop. The prompt tells the model to complete the task given in `<user input>` and to reflect on feedback from previous generations. It then asks for two tags:

```
<thoughts>
[Your understanding of the task and feedback and how you plan to improve]
</thoughts>

<response>
[Your code implementation here]
</response>
```

Arjun wraps his request in `<user input>` tags in the Python `task` string and saves the contents of `<response>`.